A runner machine that already has an SSH agent, a git credential helper, or a `.netrc` file can clone with it, without a short-lived credential being issued for each session. In Claude Code self-hosted environments (public beta, Team and Enterprise plans), the `checkout` lifecycle hook is the script that replaces the built-in clone and fetch, and it may fall back on this existing setup in place of a per-session clone credential. That option is host git authentication.